# Worked example: two SQL injection findings, two severities

A team on an Enterprise plan uses the Claude Security beta on two repositories. Each one has a SQL injection finding, and both flaws sit behind a login. One finding is rated High and the other Medium.

| | Repository A | Repository B |
| --- | --- | --- |
| Category | SQL injection | SQL injection |
| Precondition | Login | Login |
| What the attacker gets | Can read and change data | Sees a few non-sensitive fields |
| Severity | High | Medium |

**Repository A.** Reading and changing data is serious impact. The finding stops short of Critical because a login is needed. Claude Security also uses High when the attacker depends on a victim's action, or when the damage is partial, for example when data can be read but not changed.

**Repository B.** A few non-sensitive fields count as limited impact, and the login is a single realistic precondition. That pairing defines Medium.

**Why the ratings are consistent.** Claude Security assigns Critical, High, Medium, or Low finding by finding, according to exploitability in the codebase where the issue lives. The category name carries no fixed severity, so the same type of flaw can land at different levels in different repos.

**Where the team has influence.** Claude assesses severity with the project's threat model, which holds context that the code can't show. The team can tell Claude how the code is deployed, who is able to reach it, and which risks have been accepted. Claude draws on that context both for ratings and for deciding what gets flagged.